"Never close on silence" is a rule of the supplier-quote-request skill in the Claude for Manufacturing plugin. It keeps a sourcing event open until the buyer closes it or records a decision. Three things are named as not ending an event: a quiet supplier, a due date passing, and most of the bids arriving. Each run states how many suppliers responded out of how many were sent the request, as a computed figure, and names those who have not responded.